**Lecture notes: an adapter is only as wide as its protocol**

Software that joins two interfaces can pass along only what both sides are able to describe. Claude for Foundation Models, Anthropic's beta Swift package for iOS 27, macOS 27, visionOS 27 and watchOS 27 (all in beta), is a clear case to study.

*The upper side belongs to Apple.* An app talks to the Foundation Models framework: it opens a `LanguageModelSession`, marks result types with `@Generable`, conforms its own functions to `Tool` and reads history from a `Transcript`. These four names are framework surface, and Apple explains them at https://developer.apple.com/documentation/foundationmodels.

*The lower side belongs to Anthropic.* Beneath the package sits the Messages API, which is described in the Claude API reference.

*The package sits in between.* It conforms Claude to the framework's `LanguageModel` protocol, so Apple's provider protocol acts as the filter. A Messages API capability reaches the app when the protocol has a way to express it. Streaming, guided generation and tool calling pass this test. A capability with no counterpart in the protocol stays out of reach.

Six features are named as failing the test:

1. prompt caching controls (caching itself is applied automatically)
2. stop sequences
3. batch processing
4. the Files API
5. token counting
6. beta headers

Students often memorize the six and treat them as the whole boundary. They are examples of a rule, and the list is open: any other feature that Apple's protocol cannot represent is missing as well. For a feature not on the list, the useful question is whether the provider protocol has some representation for it.